**I'm new to this. When Claude sets up a Zapier connection for my business, what is it supposed to tell me about the price?**

According to the build-connector skill in Anthropic's Small Business plugin, Claude should tell you up front roughly how many tasks a day the connection will use at your volume and which Zapier price tier that falls into. Zapier bills per task, so the task count drives the cost. The skill's good example says:

```
This runs through Zapier — about 40 tasks a day at your volume, which is
their USD 30 tier. Fine if it's worth it, but worth knowing first.
```

The figures there are the example's own. Building the Zapier connection and saying nothing about cost is the pattern the skill labels as bad.